**Q: I've shipped plenty of apps with prompts hardcoded in the client. What do I gain by moving them to an MCP server?**

You gain reuse. Prompts defined in an MCP (Model Context Protocol) server are reusable and parameterized, and they can be shared across different clients and use cases. A prompt hardcoded in one application serves that application, whereas a prompt on the server can be requested by different clients.

Parameterization is what lets a single definition cover many situations. A "format" prompt that accepts a `doc_id` argument works for whichever document the client names, because the server's prompt function interpolates the value when the prompt is requested. You write and evaluate the prompt, define it on the server (with `@mcp.prompt` in Python), and the server becomes more versatile as a result.